# Reading the results of the reload methods

The TypeScript Agent SDK has separate reload methods for skills, output styles and plugins. Each one returns a response that describes what the session offers afterward, so an application can refresh its menus from the return value.

`reloadSkills()` returns the skills available once the reload is done. The entries use the `SlashCommand` shape, which is the shape `supportedCommands()` returns too.

```typescript
type SDKControlReloadSkillsResponse = {
  skills: SlashCommand[];
};
```

`reloadOutputStyles()` returns plain strings instead of objects. The array names the output styles available after the reload, and it covers built-in styles as well as custom ones.

```typescript
type SDKControlReloadOutputStylesResponse = {
  available_output_styles: string[];
};
```

`reloadPlugins()` returns a wider response with several collections, among them `plugins`, `commands` and `agents`. With Agent SDK v0.3.301 or later and Claude Code v2.1.301 or later, it can also take in new plugin folders through `addPlugins`. The following call adds one to a running query `q`:

```typescript
const result = await q.reloadPlugins({
  addPlugins: [{ type: "local", path: "/opt/my-app/plugins/reports" }]
});
const paths = result.plugins.map((plugin) => plugin.path);
```

When the folder has loaded, `paths` contains `/opt/my-app/plugins/reports`. The commands that the plugin contributes are found in `result.commands`, and its subagents are found in `result.agents`.

Note the spelling of the fields: skills arrive under `skills`, while style names arrive under the snake-case key `available_output_styles`.